**How to convert a blocking Claude API call to futures in Java**

This procedure assumes existing code that uses the Anthropic Java SDK's default client, `AnthropicClient`, which is synchronous, and a `MessageCreateParams` object named `params`.

**Step 1: convert one call site.** Insert `async()` into the chain and change the result type.

```java
// Before
Message message = client.messages().create(params);

// After
CompletableFuture<Message> future = client.async().messages().create(params);
```

**Step 2: if the whole application is going asynchronous, change the client type.** An asynchronous client built from the beginning needs no `async()` call. It accepts the same options as the synchronous client, and most of its methods return `CompletableFuture`s.

```java
AnthropicClientAsync client = AnthropicOkHttpClientAsync.fromEnv();
CompletableFuture<Message> future = client.messages().create(params);
```

**Step 3: move follow-up logic into callbacks, and know where they run.** Every client has a completion executor, the executor that starts async requests and processes their responses. Once a call completes, it also runs whatever you chained onto the future with methods such as `thenApply`. Three cases differ:

- A callback attached after the future has already completed runs on the thread that attaches it.
- Methods ending in `Async`, such as `thenApplyAsync`, bypass the completion executor.
- Handlers for async streams run on a different executor, the `streamHandlerExecutor`.

**Step 4: cancel work that nobody needs.** When the application runs on Java 9 or later, canceling the call's future also aborts the underlying HTTP request and stops any retries. The SDK supports Java 8 too, but this behavior is specified only from Java 9 on.